A script that Claude is running in a code execution container cannot finish until the client answers the tool call it made. The client learns of that call when the Claude API response stops with `stop_reason: "tool_use"` and includes a `container` ID plus a `tool_use` block, where `caller` points to the code execution run behind the call. This exchange is how programmatic tool calling (code execution version `code_execution_20260120` or later) hands a call to your application.